**Q: I thought every Claude model ran at `high` effort unless I changed it. Is that right?**

It isn't, because the default depends on the model. Effort is a per-request setting on the Claude Platform that trades cost for intelligence. Three current defaults are:

| Model | Default effort |
| --- | --- |
| Claude Opus 5.5 | `medium` |
| Claude Sonnet 5.5 | `high` |
| Claude Fable 5.2 | `high` on the Messages API |

This matters when you compare models without changing the setting. A test of Claude Opus 5.5 against Claude Sonnet 5.5 at their defaults compares `medium` with `high`. On Anthropic's subset of the SWE-bench Pro coding benchmark, Claude Opus 5.5 at `medium` scored about 2.5 points below its own `high` result, so record the effort level with each result.